**`platform_federation_rule_created`**

`platform_federation_rule_created` is the activity type in Anthropic's Compliance API feed (`GET /v1/compliance/activities`) for the creation of an OIDC federation rule. Such a rule allows tokens from a federation issuer, meaning a registered external identity provider, to authenticate as a service account, a user or an OAuth app. A rule may additionally match on token claims or on a condition expression. Those matching details are not included in the event.